**Q: The MCP server I'm connecting to Claude exposes a lot of tools and I only want a few. Is it all or nothing?**

No, you can configure the tools individually. In the Claude API's MCP connector (beta `mcp-client-2025-11-20`), the `mcp_toolset` entry in `tools` accepts two optional fields. `default_config` sets the defaults for all of the server's tools, and `configs` holds per-tool overrides keyed by tool name.

For allowlist mode, turn everything off by default:

```json
{"type": "mcp_toolset", "mcp_server_name": "example-mcp", "default_config": {"enabled": false}}
```

Then add a `configs` field to that entry with an override for each tool that you want Claude to have, using the tool's name as the key. The `mcp_server_name` still has to match a `name` in `mcp_servers`.